Keywords alone are a weaker way to ask Claude for nonprofits than a description of the work, such as "funders supporting immigrant and refugee integration programs." Stacking criteria helps too: "Environmental organizations in California with BIPOC leadership" joins subject, location, and leadership filters. After the first answer, a follow-up can request more detail on one organization or ask whether other states have similar ones. All three techniques improve results from the Candid connector, which is in beta and available to paid Claude plan users.